**I step through the first reply by hand in the Ruby tool runner. How do I let the rest run and just collect everything?**

Call `#run_until_finished`. In the Anthropic Ruby SDK's beta auto-looping tool runner (the object returned by `client.beta.messages.tool_runner`), this method lets the conversation run to its end and hands back all the messages at once, so you can process them together afterwards.

It combines well with manual control. You can pull one message with `#next_message`, inject guidance of your own with `#feed_messages`, and then stop steering:

```ruby
first_msg = runner.next_message
runner.feed_messages({role: :user, content: "Be more confident"})
all_messages = runner.run_until_finished
```

After the last line, `all_messages` holds the messages from the finished conversation.